# Settings that keep PR Steward off

PR Steward in Claude Code can be held back on a GitHub pull request by a setting at the level of the repository, the individual, or the organization's choice of repositories and authors. The remedy depends on which setting is responsible.

**Settings that only stop an automatic start.** A repository can be set to **Manual**, and each person has their own option, with values that include **Off** and **Only when tagged**. Under any of these, PR Steward doesn't begin by itself, but the comment `@claude steward` starts it on a pull request that a person opened. One exception concerns who comments. When the pull request is a teammate's and their own option is **Off**, the teammate is the one to ask for the comment.

**Manual and bots.** A bot's pull request is treated differently. Even when the `steward:` block in `.claude/skills/steward/SKILL.md` lists the bot, a **Steward** setting of **Manual** has to be changed to **On** by an Owner. Someone with write access then comments `@claude steward`. The change reaches beyond bots, since **On** also starts PR Steward on people's eligible pull requests.

**PR Steward turned off for a repository or an account.** Here the fix belongs to an Owner or Claude Ship admin of the Claude organization, who can add the repository or change which authors PR Steward works for. The author can verify the cause at https://claude.ai/settings/claude-code#pr-steward. A banner appears there when the organization has turned PR Steward off, and also when the GitHub account connected on that page is excluded.